**My instinct when rotating any secret is to kill the old one first and then hand out the new one. Any reason not to do that with environment keys for our own Managed Agents workers? We self-host on Kubernetes.**

Reverse that order. In self-hosted Claude Managed Agents, a worker that still uses a revoked environment key gets a `401` error and gives up the session it was serving, so revoking first disrupts sessions in progress.

Rotate in this sequence:

1. Create a new key for the same environment with `cma-server-admin mint-key`.
2. Set the new key as `ANTHROPIC_ENVIRONMENT_KEY` for each process that polls, and restart that process.
3. Revoke the old key with `cma-server-admin revoke-key`, but only when no worker uses it anymore.